x64 is the architecture that the Zoom plugin's deployment guide (in Anthropic's knowledge-work-plugins repository) labels the most common for Zoom Meeting SDK apps on Windows. Preparing an x64 deployment takes two steps in order. First, the `bin/aomhost` directory is removed. Then the Microsoft Visual C++ runtime DLLs, such as `msvcp140.dll` and `vcruntime140.dll`, are copied to the same directory as the SDK DLLs.